**Following the digests through a custom MCP tunnel build**

Adding a TLS-intercepting forward proxy's certificate authority (CA) to Claude Enterprise MCP tunnel images involves two sets of digests: Anthropic's and yours. The work has five ordered steps, which are to verify the published images, save the CA certificate, write the Dockerfile, build and push, and pin your digests.

**Anthropic's digests enter at step 1.** The MCP tunnel releases page lists the chart version and three digests that begin with `sha256:`. The registry is the wrong place to get them, because an older signed release would also pass the signature check. Each digest follows an `@` on a path under `us-docker.pkg.dev/anthropic-public-registry`: `charts/tunnel`, `images/tunnel-gateway` or `images/tunnel-client`.

**They return at step 4.** A single Dockerfile handles either image, because the verified image is passed in as the `IMAGE` build argument:

```bash
docker build --platform linux/amd64 --build-arg IMAGE=us-docker.pkg.dev/anthropic-public-registry/images/tunnel-gateway@<gateway-digest> \
  -t registry.example.corp/tunnel-gateway:<chart-version>-1 . &&
  docker push registry.example.corp/tunnel-gateway:<chart-version>-1
```

The platform must match your nodes or host, the registry is your own, and every build gets a new tag. Skip any build that you don't need.

**Your digests take over at step 5.** The deployment points at the images you built:

| Image | Helm `values.yaml` (`repository` and `digest`) | Docker Compose `.env` (`<repository>@<digest>`) |
| --- | --- | --- |
| `tunnel-gateway` | `gateway.image` | `PROXY_IMAGE` |
| `tunnel-client` | `tunnel.client.image` | `TUNNEL_CLIENT_IMAGE` |

On Helm, these settings go inside the existing `gateway` and `tunnel` keys. From then on, keeping the images you built current is your responsibility.